**Q: Counting which tools my agent calls**

*I'd like a tally at the end of a run showing how often each tool was used in a Claude Managed Agents session. Language is Go. Which event should I watch?*

Watch for `anthropic.BetaManagedAgentsAgentToolUseEvent`. The Anthropic Go SDK delivers one on the session's event stream when the agent uses a tool, and `event.Name` gives that tool's name, which works well as a map key:

```go
counts := map[string]int{}
for stream.Next() {
    switch event := stream.Current().AsAny().(type) {
    case anthropic.BetaManagedAgentsAgentToolUseEvent:
        counts[event.Name]++
        fmt.Printf("\n[Using tool: %s]\n", event.Name)
    }
}
```

The `stream` here is opened with `client.Beta.Sessions.Events.StreamEvents`, before the user message is sent. This snippet shows only the tool case. A full loop also answers paused tool calls, handles the idle and terminated events, and checks `stream.Err()` afterwards.